A developer who has a local copy of the anthropics/anthropic-sdk-csharp repository may want a separate project to use the Anthropic SDK for C# directly from its source code. The contributor guide, CONTRIBUTING.md, handles this case with a directory reference to the repository's `src/Anthropic` folder. After the placeholder `/path/to/sdk` is replaced with the real path of the local repository, the command is:

```sh
$ dotnet add reference /path/to/sdk/src/Anthropic
```